Every Monday, a podcast network emails its producers a digest, and the newest request is a list of all colleagues who belong to the network's Anthropic organization. The Node developer has started sketching a helper that requests a batch, remembers its position and asks again.

That helper is unnecessary. Claude Platform's Admin API, which manages the organization itself and does not send messages, lists members, and the TypeScript SDK walks the pages when the result is iterated with `for await`:

```typescript
const members = [];
for await (const user of client.beta.organization.users.list({ limit: 10 })) {
  members.push(user);
}
```

The loop continues across pages until all results have arrived, so `members` holds the full roster for the digest. The `client.beta.organization` accessor is in SDK releases from August 26, 2026 on, and the default client picks up an Admin API key from `ANTHROPIC_API_KEY`.